**Keep max effort after moving up a model in Claude Code?**

*A less capable model failed my task even at max effort, so I'm switching up. The levels have identical names, so I should stay on max, right?*

Go back to the default effort instead. Claude Code uses the same effort level names on every model, but a given level does not mean the same amount of work from one model to the next. The more capable model may complete the task with less effort, so start at the default and adjust from there.

Do a similar check whenever a new model arrives, including a newer version of the one you already use. Revisit your regular tasks and see whether a lower effort gives the same results, which might make them cheaper.